**Q: We configure everything through env vars as a habit. I've been guessing names like `CMA_PRICING__MODELS` for self-hosted Claude Managed Agents. What am I getting wrong?**

That variable doesn't exist. Many server settings have a `CMA_` environment variable, but these three model-related ones are file only:

- `models.settings`, which changes the built-in model catalog
- `compaction.triggers`, the context size at which a turn compacts its history
- `pricing.models`, the per-model token prices

Each is keyed by model ID and has to be written in the server's YAML settings file. With Docker Compose, that file is `compose.config.yaml`, next to `docker-compose.yml`. On Kubernetes, it's the `server.config` value of the server Helm chart, which you edit in your values file. Restart the servers afterward and confirm that they started.